Working in Ruby, Rust, PHP, Java or C#, you need two things to reach an authenticated Model Context Protocol (MCP) server whose tools become Claude Managed Agents (beta) custom tools: an MCP SDK and a transport setting for credentials. Ruby runs `bundle add mcp faraday event_stream_parser` and PHP runs `composer require mcp/sdk`; both set `headers`. Rust runs `cargo add rmcp --features client,transport-streamable-http-client-reqwest` and calls `.custom_headers()`. Java adds `com.anthropic:anthropic-java-mcp` and calls `.customizeRequest()`. C# runs `dotnet add package ModelContextProtocol` and sets `AdditionalHeaders`.